**Storage and audience rules for rates in the Claude for Manufacturing `onboarding` skill**

The `onboarding` skill of the Claude for Manufacturing plugin says commercial rates are stored in an `MFG_*` environment variable or the rates file, never in a file that could be committed or copied between customers. Rates are shown on internal artifacts: the cost-basis sheet, the internal margin line and priced downtime. They never appear on a customer-facing artifact, the setup summary, the config profile page, the gaps list, sample data or logs. Standard cost and scrap costing basis are exempt, because they sit in the ERP, where plenty of internal people see them.